**I'd normally write `while True` to page through an API. Why does the Claude Cookbook's loop for the Admin Messages Usage API stop at 10 pages, and does it total everything or only the last page?**

The cap, `max_pages = 10`, is a limit that the Python example sets to avoid infinite loops. The loop also exits earlier when `has_more` is false or `next_page` is empty. Totals accumulate across every page fetched from `usage_report/messages`, because the `model_usage` dictionary is created before the loop starts:

```python
model_usage = {}
page_count = 0
max_pages = 10  # Reasonable limit to avoid infinite loops
while page_count < max_pages:
    # request one page, using "page" after the first
    page_count += 1
    # add this page's tokens to model_usage, then check has_more and next_page
```

If your query spans more than 10 pages, the totals cover only the first 10, so raise `max_pages` for such a range.